# Recipe: shrinking a long coding-agent conversation that runs on a message thread

**Situation.** A coding agent on the Claude Messages API uses message threads (beta, header `message-threads-2026-08-12`), where the server holds the conversation and each continue request adds only new messages. After many tool turns, you want a short summary to stand in for the early history.

**Why it can't happen in place.** A thread is append-only, so no request can swap its earlier turns for a summary. Setting the `compaction` parameter on a request with `thread` returns a 400.

**Steps.**
1. Have your own code write the summary.
2. Open a new thread with a create request. The summary goes in as an ordinary message, and `system` and `tools` are sent again:

```json
{
  "thread": {"type": "create"},
  "system": "<your system prompt>",
  "tools": ["<your tool definitions>"],
  "messages": [{"role": "user", "content": "<summary written by your code>"}]
}
```

3. Continue from the new response `id`.

**Caching on the new thread.** To cache each turn, add a top-level `cache_control` to this create request and repeat it on every continue request, since it is a fixed field of the thread. The API places it on the last cacheable block of each request's `messages`.

**Don't confuse this with a replay.** A replay also uses a create request, but it resends the full conversation from your copy, for example after a 404 `thread_not_found`. That copy may hold `cache_control` breakpoints that you placed on message blocks yourself. Remove them from the earlier messages before replaying, and leave a single one on the final block.